An animation studio wants its rendered character to appear in a live video session in place of a webcam picture. The studio's tools engineer, working in C++ on Windows, needs an example of feeding generated images into the call.

VSDK_sendRawVideo is the Zoom Video SDK Windows sample for this job: it sends custom video as a virtual camera. The samples guide in the Zoom plugin for Claude places it fourth in the recommended learning path, under video injection.

The sample implements the `IZoomVideoSDKVideoSource` interface and sends frames with `sendVideoFrame()`. Its input is YUV420 frames and its output is the virtual camera, so the rendered images have to be supplied as YUV420 frames. The sample demonstrates YUV frame creation and frame rate control as well. It is in Zoom's official repository, https://github.com/zoom/videosdk-windows-rawdata-sample.